**MCPB packages in the MCP Registry**

MCPB is a package type of the MCP Registry (in preview) for which artifacts hosted via GitHub or GitLab releases are currently supported. In `server.json`, the entry uses `"registryType": "mcpb"`, and `identifier` is the download URL of the artifact. The entry also needs `fileSha256`, the artifact's SHA-256 hash.

```json
{
  "registryType": "mcpb",
  "identifier": "https://github.com/username/image-processor-mcp/releases/download/v1.0.0/image-processor.mcpb",
  "fileSha256": "fe333e598595000ae021bd27117db32ec69af6987f507ba7a63c90638ff633ce",
  "transport": {
    "type": "stdio"
  }
}
```